Reordering filament for a 3D-printing service means looping over dozens of suppliers, and the internal tool that does it runs for a long time. Its author is about to let purchasing staff trigger it from claude.ai and asks what happens if a run is cut off midway and someone tries again.

The tool lives on a private Model Context Protocol (MCP) server, reached through an MCP tunnel in Claude Enterprise as a custom connector. Calls through such a tunnel can be interrupted; the tunnel's limits for MCP servers cover that case. The recommended practice is to make long-running tools safe to repeat.

For this tool, the author changes the server code so that it records each supplier order it has placed for a batch and skips those on a second run. Running the same reorder again after an interruption then places no duplicate orders.